**The first call streamed, but my retry worker doesn't stream and wants a higher `max_tokens`. Can it still resume the Claude turn?**

Yes, both fields may change. Under Resumable Messages (beta, header `resumption-2026-10-08`), a resuming request adds the appended blocks and the resumption token, and may otherwise alter only these:

- `max_tokens`, `stream`, `server_timeout_minutes`, `service_tier` and `thread`
- `cache_control`, except the top-level value on a thread continue request
- the `thinking.block_binding` setting
- the authorization tokens in `mcp_servers`

Two cautions apply. A change that alters the blocks Claude sees returns `resumption_request_changed` if the token came from a `max_tokens` or server timeout stop. With prompt caching on Claude Models on Google Cloud (Google managed), the Python, Go, Java and PHP SDKs should keep `max_tokens` constant for the turn.